**Deciding which Klaviyo fixes come first**

Prioritizing flow, consent, deliverability, and reporting fixes in a Klaviyo account is a task covered by Klaviyo Skills – Automations.app, a 12-skill plugin in the Claude plugin marketplace. The listing pairs that prioritization with an audit of the account, carried out on aggregate reports and sanitized settings. Both parts belong to the skill called `klaviyo-account-audit`.